A marketing agency is rebranding, and every employee's email address will move to a new domain next month. Lena, who looks after the LLM gateway behind Claude Desktop, had planned to identify gateway users by email and now sees that those records would stop matching.

For Claude Desktop gateway single sign-on, the gateway's user record should be keyed on the identity provider's immutable user ID, so the record survives email or name changes. The claim that holds this ID depends on the provider:

- **Microsoft Entra ID**: `oid`
- **Okta and most other OIDC providers**: `sub`

In LiteLLM, the choice goes in `user_id_jwt_field` under `litellm_jwtauth`. The agency uses Entra ID, so Lena sets `user_id_jwt_field: oid` and creates each user record with that person's `oid` value as its user ID.